# A conversation about Access Transparency before an EFS launch

Two colleagues at a company that offers Enterprise Frontier Safeguards (EFS) to its customers were reviewing Access Transparency, the Compliance API record of access to your data by Anthropic personnel, for everything the feature covers.

**Priya:** I registered our bucket yesterday. Did that start anything?

**Tomas:** No. Registering alone doesn't turn Access Transparency on. Attaching a bucket or a customer-managed key to a workspace does, and so does turning on EFS or turning off Anthropic Human Review there. Anthropic can refuse either attachment while Human Review is still on.

**Priya:** Can we try it in one workspace and undo it?

**Tomas:** Once it's on, it's permanent. It also covers only that workspace. The others get no records unless Access Transparency is already on for our entire organization.

**Priya:** Then records begin the moment we save?

**Tomas:** Recording can start up to 2 hours later, and access in those hours might go unrecorded. That holds for a new workspace too. One created with EFS on has Access Transparency on before its first request, but the delay can still happen.

**Priya:** So new and old workspaces are equal?

**Tomas:** No. In a workspace that already has traffic, requests sent soon after the switch can stay uncovered for as long as they're kept. Moving the traffic to a new workspace avoids that lasting gap.

**Priya:** The general Access Transparency rules read differently in places.

**Tomas:** For the organization carrying our customers' traffic, these workspace rules replace them where they differ, and they also replace the EFS guide's Access Transparency check. They apply on Claude Platform, Claude Platform on AWS, and Claude Models on Google Cloud (Anthropic managed).